Twenty minutes of searching for a setting have turned up nothing. A developer adding seed catalog import to a farm planning app assumes that some flag must be enabled, or a special model chosen, before Claude will read a file with planting charts in it.

No such switch exists. PDF support is always on in the Messages API and always on in Managed Agents, and every Claude model can process PDFs. The developer simply includes a `document` block in the user message. In Python, with `pdf_data` holding the base64-encoded catalog:

```python
content = [
    {
        "type": "document",
        "source": {
            "type": "base64",
            "media_type": "application/pdf",
            "data": pdf_data,
        },
    },
    {"type": "text", "text": "List each variety and its sowing window."},
]
```

The file must be a standard PDF without passwords or encryption. Platforms do differ in how the file may be supplied: Amazon Bedrock, for example, takes base64 sources only.